Claude Desktop v2.19675.0 or later is required by the HIPAA configuration, an organization setting on Claude Enterprise plans. For organizations that have this configuration, Anthropic's servers reject requests coming from versions older than the minimum. The minimum isn't fixed, because Anthropic raises it over time. Administrators update Claude Desktop as part of preparing members' macOS and Windows computers before the Primary Owner applies the configuration.